The root-cause-capa skill in Anthropic's Claude for Manufacturing plugin has Claude write D4 (Root cause) of an 8D report as the leading candidate, keeping its ranking and contradicting evidence intact. Claude is told to resist flattening the ranked candidates into one confident answer, even though the form seems to invite that. If the leader is not clearly ahead, D4 states this and names the test that would settle it, so the customer sees a stated confidence and a verification plan.